**Looking up eight hex digits from a debug log**

A sailing club's race-results app prints the first 4 bytes of each signature on its signed log statements. One value, `acf4766b`, matches nothing the developer has stored.

In the Access Transparency transparency log (beta, Compliance API), those bytes are a key hash, which selects the key for verifying a checkpoint's signature line. `acf4766b` selects the key with algorithm `ml_dsa_65`, whose published SHA-256 fingerprint is:

```text
acf4766bb0f726acbfadbd97c1234eaafdc2ff8442dbc7e56f4b8ac8528d336a
```

From 2027-02-05 it signs alongside the ECDSA key `1dff5fe4`, so both are in use. The `log_keys` array from `GET /v1/compliance/transparency_log/keys` includes it only once it has started signing. From that point the developer can re-read the endpoint, take the matching entry, and confirm the full fingerprint against the value above before storing the key.